**What is `config-test`, and why is it hitting my server when nobody clicked anything?**

It's a `source.application` value. In Inference hooks, available to Claude Enterprise organizations only, that field names the Claude product behind a request. Connection tests use `config-test`, and so do automatic circuit-breaker recovery checks, which explains traffic with no admin involved. The common product values are `claude-ai`, `claude-code`, and `cowork`. Model the field as an open string, not a closed enum: new values may appear, and your AI security server must not reject a request because it doesn't recognize one.